The morning after IT rolled out a company gateway, Nadia's API key stopped getting her into Claude Code, while the colleague beside her, who works through Amazon Bedrock, was never asked to sign in again.

Both results follow from `forceLoginMethod` set to `"gateway"`, the value that sends people to a cloud gateway in place of a first-party login. When a managed source on the machine sets it, Claude Code does not accept a leftover login, an API key, or a credential from `apiKeyHelper` (the setting that runs a command to produce a credential) as a sign-in. Nadia needs to sign in through the gateway.

Two kinds of session are exempt. One selects a cloud provider through `CLAUDE_CODE_USE_BEDROCK` or a similar environment variable, as her colleague's does. The other has a host app that supplies the provider, such as Claude Desktop on 3P.